**Continuing a Truncated Claude Response with Assistant Prefill**

Every request to the Claude Messages API carries a `max_tokens` value, a ceiling on how many tokens the response may contain. When Claude reaches that ceiling, the text stops wherever it happens to be. The Claude Cookbook notebook "Sampling responses from Claude beyond the max tokens limit," published on May 8, 2024, demonstrated a way past that ceiling called prefilling. The caller sends the unfinished response back as an assistant message, and Claude carries on from the point where it stopped.

The notebook asked for five animal stories of at least 1000 words each with `max_tokens=4096`. The first response ran out partway through the fifth story, ending on the words "causing the rest of the flock". After that text was returned as an assistant message, Claude Haiku 4.5 opened its second response with "to disperse in a whirlwind of vibrant colors" and wrote through to the end of the story. The join fell in the middle of a sentence, and the two pieces read as one continuous text.

The notebook runs on `claude-haiku-4-5`, a legacy model, because Claude Haiku 4.5 is the only model on which this assistant-prefill continuation is accepted. Claude Opus 5.5, Claude Sonnet 5.5, Claude Fable 5.1 and Claude Haiku 5.5, the current models, reject a request whose last message has the assistant role and return a 400 error. Claude Haiku 5.5 is in the rejecting group even though it shares the Haiku name, so code built on the notebook's technique cannot simply be moved to it.